**Waiting for a user without timing out a Claude Code hook**

A `tool.call` hook that holds a command while a person thinks it over risks hitting its time limit, and a timed-out hook is skipped, which lets the held command run. Any wait on the mod's own promise uses up that limit. To make a timeout end in refusal, chain a `.catch` handler onto what `on` returns. To keep the user's deliberation off the clock, do the waiting inside `$.ui.ask`.